**Q: We're weighing a provider switch ourselves. For Bubble, I'd guess that porting the agent to the Claude API was the bulk of the effort?**

A: It was the smaller part, according to Zachary Tessler, AI Engineering Lead at the no-code platform Bubble. He credited the frameworks that the agent runs on, LangChain and LangGraph: "Our agent is built in langchain and langgraph, so migrating from other models over to the Claude API itself was a minimal amount of work." The bigger investment was Bubble's internal evaluation suite, which tested each model swap against quality, latency and cost to make sure that nothing regressed, meaning nothing got worse than before.